To stop Claude from issuing refunds, an e-sports league refused only `POST` requests under one path of its merchandise vendor's API. The developer asks whether that is enough.

A partial Claude Tag block entry has two weaknesses. The vendor might offer refunds through another method or path. Agent Proxy also decrypts requests to the rest of the host, which breaks client certificates and certificate pinning, so some tools can fail. Block the whole host when you can.

This Python call to the Claude Tag API (beta, Claude Enterprise only) widens the entry to every request to its hosts:

```python
client = anthropic.Anthropic()

domain = client.beta.organization.claude_tag.bundles.domains.update(
    "apr_01Tk7mWb4XcQ9dF2yLs8Vn3e",
    bundle_id="capp_011CZkZjLP1cWxj5EtMmdgbq",
    match={"ports": None, "methods": None, "path_patterns": None},
    action={"type": "block"},
)
```

The hosts stay unchanged because fields left out keep their values.